Someone who would rather talk than type a long question into the Claude app on iOS or Android can speak the prompt aloud and have it turned into text. This capability, offered in both Claude for iOS and Claude for Android, is called dictation. It replaces typing as the way to enter a prompt, while the conversation itself remains a written one with text replies from Claude.